Keeping the files from all the projects a person owns in standalone Claude Design takes a single bulk download, except under the HIPAA-ready configuration, where each project has to be downloaded separately. Chats and comments aren't part of what's saved, so anything needed from them must be preserved separately before the December 14, 2026 close. On the standalone home page, the two clicks are "Download" and then "Download everything."